**Closed-mode sandboxes won't start with a node DNS cache**

*I thought the node-level DNS restriction was an AKS quirk. We're on GKE with NodeLocal DNSCache, self-hosting Claude Managed Agents, and sandboxes stopped starting after we set `egress.mode: closed`. Why?*

The restriction applies to any Kubernetes cluster. In `closed` mode, a sandbox that can reach a DNS server on its own node doesn't start, and NodeLocal DNSCache is such a server.

Turn it off. On Azure Kubernetes Service (AKS), turn off LocalDNS if that is the server being reached. NodeLocal DNSCache can also answer at the cluster DNS address, so the address in the `worker` log may not be `169.254.20.10`. Then update any `gke.dns` value in `cma-values.yaml`, such as `nodeLocalCache`, so that it matches the cluster's new DNS setup.